# Pull request: move the screenshot triage tool to Claude Sonnet 5

**Summary.** This change switches the UI-bug triage tool from Claude Sonnet 4.6 to Claude Sonnet 5 on the Claude API. Sonnet 5 is an earlier Sonnet than the current Claude Sonnet 5.6. We picked it for this step because it offers near-Opus quality on coding and agentic work and high-resolution vision (2576px).

**Request changes**

- Removed `budget_tokens`. Sonnet 5 no longer has the manual thinking budget.
- Removed the `thinking` field. Without it, Sonnet 5 runs adaptive thinking.
- Removed every sampling parameter. Sonnet 5 rejects non-default values, and our client sends `anthropic-version: 2026-10-21`, the API version on which any value is rejected.
- Made effort configurable. Sonnet 5 accepts `low`, `medium`, `high`, `xhigh` and `max`.

**Token accounting.** Sonnet 5 has a new tokenizer that produces about 30% more tokens for the same text than Sonnet 4.6. A bug history that measured 100,000 tokens should now measure about 130,000, which costs about $0.26 at $2 per million input tokens. I raised our size alerts to match. Claude Sonnet 5.5 uses the same tokenizer, so the new counts would survive that upgrade.

**Later upgrades.** Sonnet 5, Sonnet 5.5 (previous, still served) and Sonnet 5.6 (current) have identical base prices, $2 input and $10 output per million tokens, and identical limits of 1M context and 128K max output. Cache reads are the only price that moved with Sonnet 5.5: $0.10 per million tokens, which Sonnet 5.6 keeps.